Good tests and coverage do not make an application's operational mode visible, according to Datadog's Sesh Nalla. That mode generally takes the form of a state machine, and in a normal CRUD (create, read, update, delete) app it is implicit, because control logic sits in routes, database constraints, service code, background jobs and documentation. Nalla granted that Claude Code builds such apps in TypeScript or Python very well. The scattered control logic was his reason for why Datadog did not just build a CRUD app in place of Temper, its specification-driven kernel.